**Which PHP client fits which cloud?**

A PHP application that calls Claude through a cloud provider picks its Anthropic PHP SDK class by platform. On Google Cloud, the Google managed offering takes `Anthropic\Vertex\Client`, while the Anthropic managed offering takes `Anthropic\GoogleCloud\Client` (beta). Amazon Bedrock splits by endpoint: `bedrock-mantle` goes through `Anthropic\Bedrock\MantleClient`, and `bedrock-runtime` goes through `Anthropic\Bedrock\Client`. Claude Platform on AWS has its own class outside the Bedrock namespace, the beta `Anthropic\Aws\Client`. Microsoft Foundry is served by `Anthropic\Foundry\Client`.